**Worked example: revising a survey with the Ninout connector**

Consider a hypothetical user of CREATIVE SURVEY, one of the services built on Ninout, who wants to rework a customer survey by chatting with Claude through the Ninout connector.

The user begins by asking Claude to look at the survey as it stands. The connector lets Claude analyze the structure and branching of existing forms, so the conversation starts with a review of how the questions are arranged and where the paths split.

Next the user asks about results. Claude can aggregate and analyze collected responses right in the chat, and the user decides from that analysis that one question and a few answer choices should go.

Removal is covered by the connector's deletion tools. For this case the relevant names are `delete_question` and `delete_answer_item`. The same group includes `delete_sub_item`, `delete_variable`, `delete_questionnaire_variable`, `delete_lookup`, `delete_ai_lookup`, `delete_complete_action`, `delete_service_integration`, and `delete_creative`. Separately, the connector's retrieval tools include `get_ai_lookup_request` and `get_ai_lookup_response`.

With the unwanted parts gone, the user and Claude redesign the rest interactively, settling the structure, questions, choices, and branching logic in chat. The user then asks Claude to publish. The connector supports creating and publishing forms for many use cases, from surveys like this one to inquiry forms.